Mei is writing unit tests for a recipe assistant's cleanup job. She needs a fake reply for the step that removes a customer's record from Anthropic's platform, and she has been guessing that the reply is empty.

It is not empty. The Claude API's Delete User Profile endpoint, `DELETE /v1/user_profiles/{user_profile_id}`, returns a `DeletedUserProfile` object, and that object has three fields. `type` names the kind of object and is always `user_profile_deleted`. `user_profile_id` is a string identifying the profile that was deleted, prefixed `uprof_`. `id` is a deprecated string that always matches `user_profile_id`. Mei's mock should include all three fields, while the code under test should read `user_profile_id` rather than `id`.